**Custom slash commands in Claude Code**

A custom slash command in Claude Code is a saved prompt that you run by name. You create one by adding a `.md` file to the `.claude/commands` directory. Two files there give two commands:

```text
.claude/commands/create_worktree.md
.claude/commands/merge_worktree.md
```

The benefit is reuse. A long prompt, such as the multi-step instructions for creating a Git worktree, is written once and no longer needs to be copied and pasted every time it is used.